**Interleaved thinking**

With interleaved thinking, Claude reasons again each time a tool result returns, so thinking is spread between the calls of a tool loop on the Claude API. Anthropic's inventory agent example, run on `claude-opus-5-6` with adaptive thinking and made-up records, illustrates three such points. The model thinks before fetching product MUG-7, thinks a second time before fetching supplier SUP-2, and thinks a final time before it answers whether the product will sell out ahead of a reorder.